# Design note: tracking what a Claude Managed Agents deployment depends on

A deployment in Claude Managed Agents (beta) binds an agent to the other objects it needs in order to run autonomously. If one of those objects is archived or disappears, a scheduled fire can record a failed run whose error auto-pauses the deployment. A team that cleans up vaults, files or environments should therefore keep an inventory of which deployments use them.

**Building the inventory.** The object returned by `POST /v1/deployments` supplies most of it. The `agent` and `environment_id` fields name the agent and environment, `vault_ids` lists the vaults that supply stored credentials to the deployment's sessions, and `resources` lists attached `github_repository`, `file` and `memory_store` entries. That array echoes the input minus write-only credentials. A repository's authorization token is never returned, so the response cannot serve as a copy of it.

**Recording spend limits.** The optional `budget` field is a spend ceiling stamped onto each session created from the deployment, and it is absent when none is set. Its amount is a string in cents, so "500" means $5.

**Mapping failures to inventory entries.** After an auto-pause, `paused_reason.type` is `"error"` and `paused_reason.error.type` points at the dependency:

- A vault yields `vault_archived_error` when archived and `vault_not_found_error` when it no longer exists.
- The environment has the same pair: `environment_archived_error` and `environment_not_found_error`.
- Archiving the agent, the workspace or a referenced memory store gives `agent_archived_error`, `workspace_archived_error` or `memory_store_archived_error`.
- A vanished file resource gives `file_not_found_error`.
- A vanished skill gives `skill_not_found_error`. The reference belongs to the deployment's agent, so the inventory should also record each agent's skills.
- With `session_resource_not_found_error`, a referenced resource is gone but its kind was not reported, so the referenced resources need checking one by one.